Labels of a developer's own choosing, such as an owning team, can be attached to a Managed Agents deployment when it is created through the beta Claude API. There is room for 16 key-value pairs, each key limited to 64 characters and each string value to 512, and they go in `metadata`. A longer prose explanation of the deployment's job fits a separate field with a 2048-character ceiling, `description`. A `POST /v1/deployments` request may omit either one or both.

```json
"metadata": {"owner": "data-team"},
"description": "Builds the weekly sales report."
```